**Q: We paused our Claude prompt-tuning effort for a while. Today's candidate beats the old baseline by three points, so we keep it, right?**

Not on that evidence alone. Drift of a few points on identical code between measurement days is common, so that gain may have nothing to do with your change. In eval hill-climbing (improving a Claude-powered app round by round against a fixed eval), whenever time or an environment change separates the baseline from a round, score a **no-change control** alongside the candidate. The control is the app without the proposed change, measured now. Base the keep-or-revert decision on how the candidate compares with that control, not with the stale baseline number.